Five languages coexist in the codebase of a parking meter payment service, and its developer wants an agent to write a summary of how the pieces connect. So far she has been renaming everything to `.txt` before handing it over.

Renaming is unnecessary with Claude Managed Agents, which is in beta. Source code is a supported file type, covering Python (`.py`), JavaScript (`.js`), TypeScript (`.ts`), Go (`.go`), Rust (`.rs`) and others. After uploading each file through the Files API, she mounts them under their real names with the Python SDK:

```python
resources = [
    {"type": "file", "file_id": "file_abc123", "mount_path": "/api/server.go"},
    {"type": "file", "file_id": "file_def456", "mount_path": "/web/checkout.ts"},
    {"type": "file", "file_id": "file_ghi789", "mount_path": "/device/meter.rs"},
]
```

The array is passed as `resources` to `client.beta.sessions.create`. The mounted code is read-only, so any rewritten file goes to a new path.